Terminal growth has to be lower than the weighted average cost of capital (WACC), or the terminal value of a discounted cash flow model becomes infinite. The spread between the two rates is the denominator in `Terminal Value = Terminal FCF / (WACC - Terminal Growth Rate)`, where Terminal FCF is the final year's free cash flow multiplied by (1 + Terminal Growth Rate). This calculation is the perpetuity growth method, which DCF Model Builder (`dcf-model`, in the model-builder plugin of anthropics/financial-services) prefers for terminal value.